# How to share a monorepo marketplace with your project in Claude Code

Suppose your team keeps its Claude Code plugin marketplace, the source it installs plugins from, inside a large GitHub monorepo. These steps use the `claude plugin marketplace` subcommands, which you run in your shell to add, list, refresh, and remove marketplaces.

**1. Name the repository.** Write it as `owner/repo`. Claude Code treats that as a `github` source and clones it. To pin a ref, write `owner/repo#ref` or `owner/repo@ref`. Owner and repository names must satisfy GitHub's naming rules.

**2. Choose the project scope.** The `--scope` flag selects the settings file that declares the marketplace: `user`, `project`, or `local`. Leaving it out gives you `user`, so sharing with the project needs `--scope project`. Spell the flag out, because the marketplace subcommands have no `-s` short form.

```bash
claude plugin marketplace add your-org/your-marketplace --scope project
```

The result is `Successfully added marketplace: your-marketplace (declared in project settings)`. The name in that line comes from the `name` in the marketplace's own manifest. In a terminal, the word `Successfully` is left out.

**3. Narrow the checkout.** For a monorepo, `--sparse <paths...>` restricts the git checkout to the directories you list. It applies to `github` and `git` sources only.

```bash
claude plugin marketplace add your-org/monorepo --scope project --sparse .claude-plugin plugins
```

**4. Confirm the result.** The command exits `0` when it succeeds and `1` when it fails, the same convention as the other plugin commands. Then run:

```bash
claude plugin marketplace list
```

You should see `Configured marketplaces:` followed by a `Source:` line for each marketplace you have added. With none added, the output reads `No marketplaces configured`.